`workspace_id` in the Anthropic Terraform provider block acts as a guard in a configuration that manages Managed Agents resources in a Claude API workspace created by an earlier configuration. With it set, the provider stops if the credential acts in a different workspace. The argument plays another role for a personal or service account key scoped to the organization: there, `workspace_id` determines the workspace rather than the credential.

```hcl
provider "anthropic" {
  organization_id = var.organization_id
  workspace_id    = "wrkspc_01AbCdEf23GhIj"
}
```